Missing cost basis for a tax lot is shown to the advisor as a gap and is never filled with an estimated tax figure. The affected row carries the text "— cost basis not available", and a total that depends on that row names the rows excluded from it. These two instructions govern the Est. Tax Impact column and the totals of the draft rebalance plan in portfolio-rebalance-review, a skill in Anthropic's Claude for Financial Advisors plugin.